# Troubleshooting: reading `spend_summary` from a spend limit increase request

This entry covers the Claude API's beta endpoint Get Spend Limit Increase Request, which returns one spend limit increase request, and the `spend_summary` object nested in its response.

**Symptom: a parser rejects `amount` or `period_to_date_spend` as the wrong type.**
The parser expects JSON numbers, but the example response gives money as strings. It shows `"amount": "50000"` and `"period_to_date_spend": "12050.5"`, next to `"currency": "USD"`. Declare both fields as strings and convert them before doing arithmetic. The value `"12050.5"` has a fractional part, so an integer conversion fails on it.

**Symptom: a lookup such as `currency` or `spend_limit_id` finds nothing at the top level.**
Those fields sit inside `spend_summary`. In the example response, that object holds nine keys: `actor`, `amount`, `auto_raise`, `currency`, `period`, `period_to_date_spend`, `scope`, `source` and `spend_limit_id`.

**Symptom: comparing `scope` or `source` with the string `"user"` never matches.**
Each of them is an object in the example response, with a `type` and a `user_id`:

```json
"scope": {
  "type": "user",
  "user_id": "user_01WxYzAbCdEfGhJkMnPqRsTu"
}
```

Compare `scope.type` or `source.type` instead.

**Symptom: a saved summary for a `pending` request looks out of date.**
As long as a request is `pending`, the response carries a live `spend_summary` for the requester at the request's period. A stored copy reflects only the moment it was fetched, so call the endpoint again to see current figures.